**Q: Half our team writes PHP and the other half C#. The examples I've seen use `output_config.effort` and `max_tokens`. What are those called in our SDKs?**

The casing changes with the language. For Claude Opus 5.6 requests, the names are:

| SDK | Effort setting | Output limit |
| --- | --- | --- |
| PHP, Java | `outputConfig.effort` | `maxTokens` |
| C#, Go | `OutputConfig.Effort` | `MaxTokens` |

Your PHP developers therefore use the camelCase forms, which Java shares, and your C# developers use the capitalized forms, which Go shares. Both map to the same two settings. Effort is the main control for how much Claude Opus 5.6 thinks and defaults to `medium`. The output limit is `max_tokens`, and thinking counts toward it even when that thinking isn't returned to you.